**Raised `max_tokens` and now the SDK wants streaming. Do I rewrite my downstream code?**

*My Go service reads the result of `client.Messages.New()`, and everything after it expects a whole Message.*

Your downstream code can stay. For large `max_tokens` values, the Anthropic SDK requires streaming to avoid HTTP timeouts, but it can stream internally and still hand back the complete `Message` object. That object is identical to what the non-streaming call returns:

- `client.messages.create()` in Python
- `client.Messages.New()` in Go
- `client.messages().create()` in Java and Rust
- `client.Messages.Create()` in C#
- `$client->messages->create()` in PHP

In Go, start the request with `.NewStreaming()` and collect the events with `message.Accumulate()`. This pattern fits any case where you don't need to process text as it arrives.